Checking which customers remain linked is a job that falls to the developer of an app that bills Claude API usage to customers' own organizations. Imagine Acme removes the app: the developer hears nothing from Anthropic about it, yet requests billed to Acme are refused from then on because the connection is gone. This silence on customer unlinking is how Linked billing behaves; the feature is in beta on the Claude API.